**Can my gateway inject its own `cache_control` breakpoints into calls from self-hosted Claude Managed Agents?**

That depends on the server's `inference.provider` setting. If the self-hosted Claude Managed Agents server keeps the default `anthropic` provider and reaches your model gateway through `ANTHROPIC_BASE_URL`, the gateway must add no `cache_control` breakpoints at all. If the server uses the `gateway` provider, the gateway may add one at most.

Going over either limit means that some turns can fail. Check what your gateway adds to requests for caching, and adjust it before restarting the servers with the gateway configuration.